A finance manager at a logistics firm is asked to approve putting Claude into the company Slack. Her draft budget multiplies a guessed license fee by every Slack member, and the total looks too large to sign.

That calculation doesn't match how Claude Tag, the product that puts Claude in Slack channels, is priced. Adding Claude to Slack brings no per-seat charge. Work done in channels, threads and group DMs is billed by usage, and it draws from a usage balance: an amount in the organization's billing currency that an Owner of the Claude organization funds.

Her budget line should therefore be the amount the Owner puts into the balance, not a headcount figure. Claude Tag is offered on Team and Enterprise plans on Anthropic's first-party service, and not on individual plans or third-party deployments.